# Worked example: pricing short and long requests under 1M context

When Anthropic made the 1M-token context window generally available for Claude Opus 4.6 and Claude Sonnet 4.6 on the Claude Platform, it charged standard prices across the full window and no long-context premium. The announced prices were $5/$25 per million tokens for Opus 4.6 and $3/$15 per million tokens for Sonnet 4.6.

**The arithmetic.** Take the two request sizes Anthropic compared, 9K and 900K tokens, and apply the first figure in each price pair.

| Tokens | At $5 per million (Opus 4.6) | At $3 per million (Sonnet 4.6) |
|---|---|---|
| 9,000 | $0.045 | $0.027 |
| 900,000 | $4.50 | $2.70 |

The larger request holds 100 times the tokens and costs 100 times as much. No multiplier enters the calculation, since both are billed at one per-token rate.

**The token count.** With a flat rate, cost follows the number of tokens used, and two customers quoted by Anthropic linked a larger window to token efficiency.

One raised its Opus context window from 200k to 500k and reported that the agent "runs more efficiently — it actually uses fewer tokens overall."

The customer behind the Devin Review agent said large diffs had not fit in a 200K window. The agent had to chunk context, which led to more passes and lost cross-file dependencies. With Opus 4.6 and 1M context, the team fed in the full diff and reported higher-quality reviews from "a simpler, more token-efficient harness," calling the agent significantly more effective.